Say the MCP servers behind a Claude Enterprise MCP tunnel sit in `192.168.0.0/16`, one of three IPv4 ranges the proxy can reach without configuration, alongside `10.0.0.0/8` and `172.16.0.0/12`. If the operator then allows one more range and lists only that one, all three defaults are gone, and `mcp-proxy` can no longer connect to those servers. Repeating `192.168.0.0/16` next to the new range in `upstream.allowed_ips` keeps them reachable.